**Q: My MCP server is halfway through handling a request and needs an answer from the user. How does it get one?**

Under Model Context Protocol (MCP) version `2026-07-28`, the server asks inside its reply. It answers the request with an `InputRequiredResult`, which can carry, for example, an `elicitation/create` request (elicitation means asking the user for input). The exchange runs like this:

1. The client sends the request.
2. The server replies with `InputRequiredResult`.
3. The client has the host ask the user, and the host passes the user's response back.
4. The client sends the original request again, now with the input.
5. The server returns its response.

Expect to see the same request twice on the server side: once without the input and once with it.